`ThinkingConfigDisabledParam`, wrapped in the `OfDisabled` field of the thinking union, is how the Anthropic Go SDK expresses a Claude API request without thinking (Claude's internal reasoning):

```go
anthropic.ThinkingConfigParamUnion{OfDisabled: &anthropic.ThinkingConfigDisabledParam{}}
```

Three models refuse this value outright. Claude Opus 5.6, Claude Sonnet 5.6 and Claude Opus 5.5 answer it with a 400 at every effort level, since thinking is always on for them. Developers who want those models to reason less lower `Effort` under `OutputConfig`, the setting that controls thinking depth.